**My Claude Desktop MDM template sets headers with `inferenceGatewayHeaders`. Is that the current name? And which key takes a Claude API key?**

Your template uses the old name. In Claude Desktop v1.8089.0 (2026-05-19), `inferenceGatewayHeaders` was renamed to `inferenceCustomHeaders`, an object key for custom inference headers. The same release added `inferenceAnthropicApiKey`, a string key for the Claude API key. Both names are for plist or registry deployment.

The two settings sit at different depths in JSON for local-file or bootstrap remote configuration. The API key is `inference.credential.apiKey`, while the headers object is `inference.customHeaders`, outside `credential`. Fill in the placeholders:

```json
{
  "inference": {
    "credential": {
      "apiKey": "<string>"
    },
    "customHeaders": "<object>"
  }
}
```